**Gateway connection check failures in Claude Tag: reachability comes first**

The gateway connection check in Claude Tag's Federated agent access needs Claude to reach your gateway's address from the internet over HTTPS. When the **Connect a gateway** dialog reports a failed check, rule this cause out before any other. Confirm three things: the host name resolves publicly, the TLS certificate is valid, and no VPN stands in front of the gateway. Once those hold, move on to how the gateway answers the check's test tokens.